Every user in a Claude Enterprise organization loses access once total consumption reaches a cap that, under Standard and Premium seats, counted only usage credits. The amount carries over unchanged to usage-based Claude Enterprise seats while covering all consumption, which is why raising it ahead of the seat migration is worth considering, particularly when the figure is low. That cap is the org-level spend limit.